A client relationship manager has a report prepared with Claude's help and a client waiting for it. She wonders whether she can forward it as it stands and who answers for its contents. Anthropic's guide "The AI investment firm" sets the rule that a person signs off. A person reviews and approves the work before it goes to a client, gets filed or is acted on, so her report needs that review and approval before it is sent. The guide states that Claude doesn't provide investment, legal, tax or compliance advice. It also says each firm remains responsible for its decisions and its regulatory obligations. The same review step applies to work that is about to be filed and to work that someone is about to act on.